A developer who wants Claude Code to run through a Google Cloud project first needs to know which of two offerings that project uses, because each has its own Claude Code setup procedure. One is called Claude Models on Google Cloud (Anthropic managed). The other is managed by Google and was known as Vertex AI before taking its current name, Google Cloud's Agent Platform. Someone who knows the service as Vertex AI should therefore follow the Agent Platform configuration for Claude Code.